**Onboarding memo: your first week with Security posture data**

Welcome to the team. Much of our tooling answers one question: how do an organization's security controls look at this moment? The answer comes from the Security posture endpoint in Anthropic's Compliance API, which has to be enabled before any of this works.

Every call triggers a fresh evaluation. The controls are checked when the request is made, and each evaluated control comes back as one entry. Coverage extends to most of an organization's security controls, so please avoid labeling a report "all controls."

Your credential is a Compliance Access Key. Two things must be true of it:

1. It holds `read:compliance_org_data` or `read:org_audit`. One of the two scopes is enough.
2. It covers the organization whose ID appears in the path.

Coverage depends on how the key was issued. A key for the parent organization reaches any linked organization. A key issued for a single organization can name that organization and no other. Even with the parent key, one request returns one organization, so a report on three organizations needs three requests.

Try this first, replacing the UUID with one of ours:

```bash
curl --fail-with-body -sS \
  "https://api.anthropic.com/v1/compliance/organizations/91012d09-e48b-438e-a489-1bebfd8fa6f9/security_posture" \
  -H "x-api-key: $ANTHROPIC_COMPLIANCE_ACCESS_KEY" \
  -H "anthropic-version: 2026-10-21"
```

The method is `GET`, and the path pattern is `/v1/compliance/organizations/{organization_id}/security_posture` on `https://api.anthropic.com`. The key travels in the `x-api-key` header, and `anthropic-version` carries `2026-10-21`, the value used in Anthropic's cURL example.